A drone-inspection company's Rust terminal dashboard has a new panel listing who belongs to its Anthropic organization. The panel renders, yet colleagues keep saying their names are absent. The developer had awaited the list call the way she awaits every other future.

That member list belongs to the Admin API, which manages the organization on Claude Platform rather than sending messages. The Rust SDK puts it behind a feature that the project enables when adding the crate:

```bash
cargo add anthropic --features admin
```

A list call can then be consumed in two ways, and they return different amounts:

```rust
// one page only
client.beta().organization().users().list(UserListParams::new().limit(10)).await

// walks all pages
client.beta().organization().users().list(UserListParams::new().limit(10)).auto_pager()
```

Her `.await` fetched the first page and nothing more. Because the panel has to show the whole team, it should use `.auto_pager()`, which fetches the later pages.